An operations analyst moved tokens out of a company wallet this morning. An hour later she ran a balance check, and that token came back flagged with a gap. She wonders whether the books are wrong.

They may not be. The tres-asset-balance-validation skill in the TRES Finance plugin for Claude Code, which compares TRES wallet balances with DeBank, warns of sync lag. TRES balances reflect the last sync time, so recent on-chain activity may show up as a discrepancy against DeBank. A transfer made after the last sync, like hers, is the kind of activity this caveat describes.

Sync lag is one of the topics in the report's Notes & Caveats. The report can be rebuilt with fresh data at any time by re-running the skill.